Claude Opus 4.6, Claude Sonnet 4.6, Claude Opus 4.5 and Claude Haiku 4.5 give thinking summaries a particular shape in the Claude API: the first few lines carry more detail than the remainder. A thinking summary is the condensed reasoning returned when `display` is `"summarized"`. Timing is a separate, model-dependent matter. Some models stream the summary while Claude thinks, and others deliver it only once the reasoning has ended.